`external_user_details.account_status` records, on a Claude API user profile, the status of the entity's account on the platform that created the profile. It takes one of three values. `active` means the platform has neither restricted nor barred the account. `suspended` means the platform has restricted the account and may restore it. `blocked` means the platform has barred the account.

```json
{ "external_user_details": { "account_status": "active" } }
```